Every few turns, Priya copies Claude's answers into a notes file, because she worries that her screen reader won't be able to get back to them later. She is a technical writer using Claude Code to restructure a set of tutorials.

In Claude Code's screen reader mode, that habit is unnecessary. Claude Code leaves everything it prints in the terminal's scrollback, the history of earlier output, so Priya can re-read previous turns with her screen reader's review commands or with her terminal's search. The mode prints scrolling text instead of fullscreen rendering and ignores the `tui` setting. She starts it with `claude --ax-screen-reader`.

One exception applies. Attaching to a background session, with `claude attach` or from agent view, enters the terminal's alternate screen, which has no native scrollback. To leave it, she presses Left Arrow on an empty prompt, or Ctrl+Z if a dialog has focus.